On a whiteboard, the backend developer of a podcast show-notes generator draws boxes for how her Azure Container Apps service will prove who it is to Claude. She adds one more box labelled "timer that renews credentials" and wonders whether she has to build it.

Workload Identity Federation on Claude Platform reduces the runtime path for an Azure managed identity to three steps:

1. Fetch a Microsoft Entra token for the managed identity.
2. Exchange it at `POST /v1/oauth/token` for a short-lived Anthropic access token.
3. Call the Claude API with that access token.

The timer box can be erased. An Anthropic SDK that is given an identity token provider (`identity_token_provider` in Python) runs the exchange and the refresh loop on its own. Where that option takes a token provider, the SDK calls it again for each refresh, so her code only has to supply step 1.